**devexpress-xaf-business-logic-xpo**

`devexpress-xaf-business-logic-xpo` is a sub-skill of `devexpress-xaf-business-logic` within Dx Xaf, a Claude marketplace plugin for DevExpress XAF (eXpressApp Framework). It is meant to be loaded when the XPO ORM (object-relational mapper) is detected. The sub-skill holds XPO-specific CRUD (create, read, update, delete) and business logic patterns for XAF applications, covering `UnitOfWork`, `Session`, `XPCollection`, and `XPQuery`.